**Memory (MCP reference server)**

Memory is one of the current official reference servers for the Model Context Protocol (MCP). It is a persistent memory system, and it is based on a knowledge graph. Together with the other reference servers, it demonstrates core MCP features and SDK usage. The Memory code is in the `src/memory` folder of the `modelcontextprotocol/servers` repository on GitHub.